**Human evaluation of Claude's legal summaries**

Human evaluation means that legal experts assess the quality of the summaries that a Claude summarization prompt generates. Those experts can fill two roles: creating the reference summaries and evaluating the generated ones. At scale, this kind of review is expensive and time-consuming. It is therefore often carried out on only a few summaries, serving as a validation check before a legal summarization solution built on the Claude API is deployed to production.